**Metadata from a site is still content from a site**

Network entries and tab titles can look like neutral facts reported by the browser, yet they originate with the page being visited. Console entries, download names, screenshots, and visible text have the same origin. An application that lets Claude operate a browser should therefore give none of these values any trust. The guidance covers whatever a page returns through the beta browser toolset class in the Claude SDKs for Python and TypeScript.